The Slack × Claude Managed Agents quickstart is a runnable app in the `managed-agents/slack` directory of the anthropics/claude-quickstarts GitHub repository. It connects Slack to Claude Managed Agents, which are agents that Anthropic runs, with server-side sessions, sandboxed tools and an event stream for the application to consume. A Slack user writes an `@mention` of the agent, and the agent's reply comes back in the same thread.